Before booking engineering time, the head of development at a theater ticketing company wants a quick screen: can her team's Claude Platform on AWS projects join a safeguards beta at all? There is a staff scheduling tool and a seat-finder chatbot that venues buy from the company.

Enterprise Frontier Safeguards (EFS) is in beta, open only to eligible organizations, and subject to three limits. First, it is for the organization's internal use only, unless Anthropic approves the company to offer EFS to its customers, so the seat-finder needs that approval while the staff tool is internal. Second, an organization with HIPAA readiness turned on can't get EFS. Third, EFS can't be combined with some Anthropic access programs, so she should tell the Anthropic account team or Anthropic support which programs the company's organizations use. The Cyber Verification Program is compatible.